**generate_samplesheet.py in the nextflow-development skill**

`scripts/generate_samplesheet.py` builds the samplesheet, the CSV file listing a run's samples, in Step 4 of the `nextflow-development` skill from Anthropic's Bio-Research plugin. It discovers FASTQ, BAM and CRAM files, pairs R1/R2 reads, infers sample metadata, and validates the result before writing it. For the sarek pipeline, it prompts for tumor/normal status if that is not auto-detected. With `--validate`, it checks a samplesheet that already exists.

```bash
python scripts/generate_samplesheet.py /path/to/data <pipeline> -o samplesheet.csv
python scripts/generate_samplesheet.py --validate samplesheet.csv <pipeline>
```